**Q: Our desktop-automation agent runs on Claude Haiku 4.5 with computer use. Can we keep the same tool setup when we upgrade to Haiku 5.5?**

Expect to change it if you run on the Claude API or Google Cloud. On those two platforms, computer use (the feature that lets Claude operate a computer) with Claude Haiku 5.5 needs the `computer_toolset_20260801` toolset. This is one of the breaking changes for code written for Claude Haiku 4.5, so swapping the model alone is not enough for a computer use agent.

Plan the migration as two edits made together: switch the model to Claude Haiku 5.5, and move the computer use configuration to `computer_toolset_20260801`. The requirement as stated covers the Claude API and Google Cloud specifically.